A team that has a working Ruby Message Batch on the Claude API and now wants a beta feature in it has to edit the call that submits the batch. Next to the `requests:` argument goes a second one, `betas:`. The receiver changes as well, gaining `beta` after `client`, so the Claude Ruby SDK path becomes `client.beta.messages.batches`. Below, `beta_features` and `my_requests` are the team's own variables.

```ruby
client.beta.messages.batches.create(betas: beta_features, requests: my_requests)
```